**`tasks:write:task` and the core Zoom Tasks scopes**

`tasks:write:task` is the sole granular OAuth scope listed for "Create a new task" in Zoom Tasks; no admin variant appears beside it. The four other core endpoints each have one: `tasks:update:task` for updating task fields, `tasks:delete:task` for deleting a task, `tasks:read:task` for getting task details and `tasks:read:list_tasks` for listing tasks, all available with `:admin` too. This is how the partner-built Zoom plugin for Claude (anthropics/knowledge-work-plugins) records them in its granular scopes reference.